`context.info()` is a method on the `Context` argument that the Python SDK for the Model Context Protocol (MCP) automatically provides to tool functions. It sends a log message to the client while the tool is still executing. The call is awaited inside an async tool function and takes the message text:

```python
await context.info("About to do research...")
```

The server only emits the message, and the client application chooses how to present it to the user.